Marketing staff at a sportswear brand keep messaging the IT team with screenshots of blocked Claude requests that say only "RULE_17_MATCH". Nobody outside the team knows what the code means, so people resend the same text and get blocked again.

The code comes from the brand's AI security server for Inference hooks, a feature limited to Claude Enterprise organizations that lets the server allow or deny each governed request. Whatever the server puts in `deny_reason` is shown to the user on a block, so the field should be written for that person. A scanner code that only the security team can interpret gives them nothing to act on. The text should say what to change, such as which kind of content to remove.

The developer maps each internal rule to a sentence, for example "Remove the campaign launch dates and try again." He keeps it short, because the text is truncated at 500 characters.